**A cache breakpoint on `tool_result` when thinking is stripped**

A cache breakpoint marks the content before it for prompt caching in the Claude API. Placed on a `tool_result`, it covers the thinking block (Claude's reasoning) that preceded the `tool_use`.

```text
User:      What's the weather in Paris?
Assistant: [thinking 1] [tool_use]
User:      [tool_result, cache breakpoint]
Assistant: [thinking 2] [text]
User:      [text, cache breakpoint]
```

On Claude Haiku 4.5, which strips earlier thinking by default, the final user text message removes `[thinking 1]` along with `[thinking 2]`. The cache misses from `[thinking 1]`, which sits ahead of the first breakpoint, so that breakpoint offers no protection.